Skipping renewal while an MCP tunnel's server certificate still has plenty of time left is opt-in on Claude Platform (research preview). Without a threshold, `setup renew-cert` works with a value of `0` and issues a new certificate each time it is invoked. Supplying a duration changes that: the command leaves the current certificate alone whenever its remaining validity exceeds the duration. The option that takes this duration is `--renew-before`.